A translator running a one-person agency had two unpaid bills: one slightly late, the other long past due. She did not want to send both clients the same message.

The `chase-overdue-invoices` skill in the "[Retiring] Intuit QuickBooks" plugin, listed in the Claude marketplace, sends payment reminders for invoices with the tone matched to aging. Aging refers to how long an invoice has been outstanding, so the wording of a reminder follows the invoice's age.

The skill's description tells Claude to always use it when the user asks to "send a reminder", "send reminder to invoice" or "remind about invoice". She could phrase her request in those words. This connector leaves the directory on Dec 22, 2026 and stops working in January 2027.